The advisor thread's usage in Claude Managed Agents (beta) records the tokens spent on a consultation, which is the primary thread's mid-turn request for guidance from the advisor model. Those same tokens are also part of the session's totals. Pricing follows the advisor: a consultation is charged at the rates of the model set in the `advisor` member of the agent's `multiagent` block, not at the rates of the agent's own model.